A prospective volunteer needs to know why a position exists, what its main responsibilities are, how much time it takes, which qualifications and training it requires, and what benefits it offers. Claude answers all six points for each position in the role descriptions it produces for Claude Academy's use case "Create a volunteer management system". The positions described there are Reading Tutors, Reading Buddies, Event Coordinators and Administrative Volunteers.